**Questions and answers about the Polar Analytics plugin for Claude**

**Which problem does Polar say that the plugin solves?**
Polar calls it the "different answer every time" problem, and it claims that Polar Analytics eliminates it.

**How is that supposed to work?**
In Polar's description, each query is run under the brand's own rules. Three kinds are named: business definitions, exclusions and attribution logic (the rules that assign credit for results). The plugin applies them to every query.

**Can a company with several stores use it?**
Yes, according to the plugin's listing in the Claude marketplace, which states that Polar Analytics supports multi-store setups. The same listing says that it works with major e-commerce integrations.

**How many tools does the plugin give Claude, and what are they called?**
There are 11. In the order that the marketplace shows them, they are:

```
get_context
list_dashboards
get_dashboard_details
list_dimensions
get_dimension_values
get_view_details
get_metrics
get_custom_dimension_details
generate_report
generate_app_report_link
rate_report
```

**Which of the tools have reports in their names?**
The last three do: `generate_report`, `generate_app_report_link` and `rate_report`.

**Do the other tool names follow a pattern?**
Each of the first eight begins with `get_` or `list_`. The two `list_` tools are `list_dashboards` and `list_dimensions`. The six `get_` tools refer by name to context, dashboard details, dimension values, view details, metrics and custom dimension details.